Cancelled or left unanswered are the two outcomes for a pending permission prompt when a `claude -p` run, Claude Code's non-interactive mode, is shut down. It stays unanswered when the process receives SIGTERM directly. Cancellation happens the moment Claude Code's input ends, and that input is ended ahead of any signal when a program closes the session through the Agent SDK.